**Q: We're running a really short push, and a weekly schedule feels too coarse. Am I right that the calendar from the Marketing plugin's campaign-plan skill can go daily? What does it look like?**

A: You're right. In Anthropic's Marketing plugin, the campaign-plan skill's content calendar is week-by-week, or day-by-day for short campaigns. It is formatted as a table with five columns:

```markdown
| Week | Content Piece | Channel | Owner/Notes | Status |
|---|---|---|---|---|
```

The calendar shows what content to produce, which channel each piece targets, and the key milestones and deadlines. It also records dependencies between pieces. The skill's own example of a dependency is "landing page must be live before paid ads launch".